**Q: Round 4 scored way down, but it also hit loads of timeouts. Count it as a failed change?**

Check `errors.jsonl` before deciding. In the `/claude-api hillclimb` loop, which iterates on a Claude-powered app against a fixed eval, that file records each round's infrastructure health: retries, timeouts and served-model mismatches.

Compare round 4's error profile with that of the baseline, your starting-point run. If the two differ grossly, the round is void-and-rerun. It isn't a comparable data point, so don't use its score to judge the change in either direction. Rerun the round and evaluate the change on the new result.